`tool_removal` is the block that a harness appends to withdraw a tool from a Claude conversation that is already under way. Preserved thinking normally calls for freezing a running conversation's `system` and `tools`, but that freeze does not delay safety work. A tool removed for safety is taken away in running conversations as well as new ones, through the appended `tool_removal` block. An instruction changed for safety travels the same route as an appended system message. In both cases the change is added after the existing history instead of rewriting it.